Compose paths differ between self-hosted Claude Managed Agents 0.15.0 or earlier and the releases that follow. This matters to Docker Compose deployments that have their own Compose files or that mount their own files. Such a deployment must update the earlier Compose paths as part of the upgrade. If the old paths remain, the new stack doesn't find those files.